**Q: Claude's reply in a `cowork_remote` transcript discusses a long log the user pasted, but I can't find that text or any placeholder. Where did it go?**

If the session is one that a chat in the unified Claude experience continued in, check the chat record. User messages in that remote session don't include attached files or long pasted text, and they usually give no sign that such content exists, so a missing placeholder doesn't mean nothing was provided.

Retrieve the chat through the Claude Compliance API chat endpoints (Get chat messages), where these items are listed in `files`. Retain the session transcript as well, because it can contain material the chat lacks. The remote session endpoints are available only to Claude Enterprise organizations.